**Design note: two network hops, two sets of rules in an MCP tunnel**

Network planning for an MCP tunnel on Claude Platform (a research preview feature) goes wrong when two separate connections are treated as one. This note separates them.

*Hop A: cloudflared to the tunnel edge.* cloudflared is the component that makes the outbound connection to the tunnel edge. The firewall must let it send both TCP and UDP traffic on port 7844. A rule that blocks this port is among the common reasons a tunnel never connects.

*Hop B: proxy to upstream MCP server.* The proxy routes each request to the MCP server behind it, called the upstream. This connection supports IPv4 only. It is also filtered by destination: unless configured otherwise, the proxy dials nothing outside the three RFC1918 private ranges.

| RFC1918 range allowed by default |
| --- |
| `10.0.0.0/8` |
| `172.16.0.0/12` |
| `192.168.0.0/16` |

The filter exists as protection against SSRF (server-side request forgery), in which a server is induced to send requests to destinations it should not reach.

*Consequences for the design.* The egress range that cloudflared uses toward the edge belongs to hop A. It says nothing about which upstream addresses the proxy accepts or which IP version hop B uses. Place upstream MCP servers where their hostnames resolve to IPv4 addresses, and expect extra configuration if those addresses are not private.

That configuration is the proxy's `upstream.allowed_ips` list, which takes the place of the default ranges once it is set. Do not plan on listing `0.0.0.0/0` there for a deployed tunnel. That entry switches SSRF protection off entirely and should be avoided anywhere other than local testing.